Four of the six settings levels that explain where a Slack workspace's guest policy or instructions come from carry identifiers: the channel, parent-channel, grid-channel and workspace levels. The remaining two are empty, so a Terraform configuration has no identifier to read from them. In the Anthropic Terraform provider's `anthropic_beta_claude_tag_slack_workspace` data source, under `sources.guest_policy` and `sources.instructions`, the two levels without nested attributes are `default` and `slack_default`.

```
default                (empty)
slack_default          (empty)
slack_channel          slack_channel_id
slack_parent_channel   slack_channel_id
slack_grid_channel     slack.channel_id, slack.workspace_id
slack_workspace        slack_workspace_id
```